A machine learning instructor is preparing a lesson on how to grade automatic summaries and wants an example that mixes ready-made checks with handwritten ones. The summarization evaluation in Anthropic's claude-cookbooks repository fits. It runs on Promptfoo, an evaluation tool that offers various built-in test types and also lets users define their own.

The suite uses four kinds of evaluation. One comes out of the box with Promptfoo: the contains method. The other three are custom scripts. `bleu_eval.py` implements the BLEU score for similarity to reference texts, `rouge_eval.py` implements the ROUGE score for comparison with reference summaries, and `llm_eval.py` uses language models to assess generated text. His students can read those three files to see evaluations defined by the user.